**A teammate says any Mythos model can use keep-tail compaction on Claude Platform on AWS. True?**

It isn't. Claude Platform on AWS lists no Claude Mythos model for keep-tail compaction, the beta Messages API feature (header `compact-2026-09-04`) that summarizes older turns and keeps the latest ones word for word. The models supported there are Claude Fable 5.2, 5.1 and 5; Claude Opus 5.6, 5.5, 5, 4.8, 4.7 and 4.6; Claude Sonnet 5.6, 5.5, 5 and 4.6; and Claude Haiku 5.5.

Your teammate may be thinking of Amazon Bedrock, a different platform, which lists Claude Mythos 5.1 and 5, or of Amazon Bedrock (bedrock-runtime), which lists Claude Mythos 5.2 and 5.1.